**Channel member edits** is the Claude Tag scope setting that can stop members from changing a channel's default model from Slack. Normally, asking Claude to make a model the channel default changes the channel's **Model** setting, which picks the model new sessions start on. When **Channel member edits** is **Block**, that request doesn't change it. Members also have a narrower option: asking Claude in a thread to use another model switches that thread.